Users of Dario's desktop Model Context Protocol (MCP) client keep mistyping argument values for a server's prompts. His workaround is a hard-coded list of suggestions that goes stale whenever the server changes.

MCP lets the client ask the server instead. `completion/complete` is a request from client to server for completion options. In schema version 2026-07-28 its type, `CompleteRequest`, requires four fields: `jsonrpc: "2.0"`, an `id` (a `RequestId`), `method: "completion/complete"` and `params` (`CompleteRequestParams`).

```json
{
  "jsonrpc": "2.0",
  "id": "completion-example",
  "method": "completion/complete",
  "params": {
    "_meta": {
      "io.modelcontextprotocol/protocolVersion": "2026-07-28",
      "io.modelcontextprotocol/clientInfo": {
        "name": "ExampleClient",
        "version": "1.0.0"
      },
      "io.modelcontextprotocol/clientCapabilities": {}
    },
    "ref": { "type": "ref/prompt", "name": "code_review" },
    "argument": { "name": "language", "value": "py" }
  }
}
```

This request asks for options matching `py` for the `language` argument of the `code_review` prompt.